**Briefing for estimators: how quote-build handles evidence**

Estimators who use the quote-build skill in Anthropic's Claude for Manufacturing plugin can expect four practices in how past jobs and hours are presented.

*Comparables come with their differences.* The skill directs Claude to look first for prior jobs on the same part number, and after that for similar parts by material, process and size. Each one is shown with the reason it is comparable and the ways the new job departs from it, such as half the quantity, a different finish or eighteen months of material inflation. Without those differences the estimator cannot weigh it. If nothing comparable exists, Claude says so clearly and offers no confident number.

*History is counted in code.* The number of orders, the number for this customer, the closed work orders and the dates they span are each a filter run over the data. Each result goes with its filter into the figures block defined in `shared/computed-figures.md`. The skill warns that "Consistent across five orders" written from memory misses the sixth, which tends to be the customer's own.

*Weak evidence is ranked low.* Hours come from a four-rung ladder: routing, closed-job actuals, geometry-derived hours, first principles. Actuals flagged `probable_standard` never rank above geometry-derived hours on rung 3. Library feeds (`fusion_default`) sit on rung 4 under the label "library defaults, not plant data." Setup and run hours stay separate on every rung.

*Disagreement is measured.* Where two rungs exist, code computes the variance between them. It is flagged, with its drivers named, above the threshold in the Plant context configuration, or above 15%, printed word for word as "default threshold, not plant-set". All hours, ranges and variances go to the figures block.